`proxy` is the Bun-specific key that the Anthropic TypeScript SDK's `fetchOptions` object carries when requests should travel through a proxy. `fetchOptions` holds custom options for the SDK's `fetch` calls, and on Bun the value of `proxy` is the proxy's URL, written as a plain string.

```typescript
const client = new Anthropic({
  fetchOptions: {
    proxy: "http://localhost:8888"
  }
});
```

Node.js and Deno use different keys for the same job.